**How to trace past spawn requests in the orchestrator log**

These steps apply to Claude Code self-hosted environments, a public beta on Team and Enterprise plans. The orchestrator runs your `spawn-runner` hook for each runner request from Anthropic. The reason for a request, `CLAUDE_RUNNER_SPAWN_REASON`, requires Claude Code v2.1.318 or later on the orchestrator.

1. Get the session's `CLAUDE_RUNNER_SESSION_UUID`. The `session_...` ID is the wrong search key.
2. Search the log of every orchestrator replica for `session=` together with that UUID.
3. Classify each match. `[runner:orchestrator] ok session=` means the hook exited 0. `[runner:orchestrator] nack session=` means the orchestrator is reporting a failed spawn request to Anthropic.
4. Read the value after `reason=`. An unset reason prints as `reason=-`.
5. Continue according to the value.

For `hook_failed`, go back to the session's last `nack session=` or `stop: handing back session=` line before the request. The spawn error that the orchestrator sent comes after the `reason=` value and can run onto the next lines. A `handing back session=` line clears the hook, because the orchestrator was stopping and never ran it.

With `no_runner_registered`, no runner registered for the previous request within `--expected-spawn-seconds`, and Anthropic recorded no failure report. An earlier `stop: no nack for session=` or `nack failed session=` line shows that no report was recorded, so read any hook error before it. After an `ok session=` line, verify that the runner started and registered in time. If no replica logged the request, look for orchestrator restarts and `poll failed` lines.

`requeued` means the session went back into the queue, for example because an Owner selected **Retry** or a blocked session received a new message. If it repeats for one session, read the error on its `nack session=` lines, or the runner's log when the hook exited 0.